**What is PaperOffice in the Claude marketplace?**

PaperOffice is a plugin listed at claude.com/marketplace/plugins/paperoffice. It calls itself "the headless DMS for Claude", where DMS stands for document management system, and it is aimed at companies: its tagline reads "Built for companies. Ready for AI agents." Once it is connected, Claude can search, read and extract from documents, approve them, send them for signing and archive them. All of this happens inside the user's own PaperOffice account and with that user's permissions, so Claude handles the documents that the person already has access to in PaperOffice.